**The "Get access" steps and failed Safety Case list requests**

"Get access" is the step-by-step access setup for the Safety Cases API. It also serves as the checklist to use when you can't list Safety Cases. If the list request returns a 401, 403, or 404 error, compare your own setup with every one of those steps. The same remedy covers all three status codes.